**Q: Idea: when Claude Opus 5.5 fast mode hits its limit, fail over to Claude Opus 5.6 fast mode for fresh quota. Will that work?**

It won't give you extra room. On platforms where both models have fast mode, Claude Opus 5.5 and Claude Opus 5.6 share a single fast mode rate limit. Fast traffic to either one counts against the same limit, so once Opus 5.5 requests have used it up, Opus 5.6 fast requests face the same exhausted limit.

Fast mode is the premium setting for higher output tokens per second, and its rate limit is separate from standard rate limits. Exceeding it returns a `429` error with a `retry-after` header. Note that on Claude Models on Google Cloud (Google managed), Google Cloud manages rate limits and quotas.